Each week, new companies sign booth contracts for a regional manufacturing fair, others change their details, and a few withdraw. Hiroshi, who runs operations, wants his contract system to push those changes into the fair's Zoom Events listing automatically.

Two Zoom classic OAuth scopes fit this job, according to the Zoom plugin's classic scopes reference in Anthropic's knowledge-work-plugins repository:

```
zoom_events_exhibitors:write
zoom_events_exhibitors:write:admin
```

An OAuth scope is a permission that an app requests from Zoom. Both of these carry the description "View and manage exhibitor information for an event", and both cover the same three APIs. Create an exhibitor handles a newly signed company, Update exhibitor for an event handles changed details, and Delete an exhibitor handles a withdrawal. List exhibitors and List sponsor tiers are listed under the exhibitor read scopes instead.